**`model` as an object with an ID and three settings**

`model` on a Claude Managed Agents (beta) agent holds more than an ID. `effort` sets the effort level, `speed: "fast"` runs fast mode at premium prices, and `inference_geo` pins where inference runs. Updating to a new model replaces the entire value, which resets each setting left out. Retrieve the agent, then send what you want to keep. In Python:

```python
updated_agent = client.beta.agents.update(
    agent.id,
    version=agent.version,
    model={
        "id": "claude-opus-5-6",
        "effort": "medium",
        "inference_geo": "us",
    },
)
```